Hannah, a freelance developer, loses the first hour of each new job to the same chores: finding the current library release, writing config files, and remembering which files to keep out of version control. This time the job is a Claude agent.

The `/new-sdk-app` command from the Agent SDK Development Plugin does that setup for a Claude Agent SDK application. It checks for the latest Agent SDK version and installs it. It creates the necessary project files and configuration. It sets up the environment files `.env.example` and `.gitignore`. It also supplies a working example tailored to the use case, having first asked about the agent type and starting point. Hannah starts it like this and answers the questions that follow:

```bash
/new-sdk-app customer-support-agent
```